**Can sandbox code still be talking to the Claude API once we've migrated?**

*I'm inheriting a Managed Agents project. The handoff note says the `limited` sandbox migration is complete, so I expected zero Claude API traffic from inside.*

It can. The migration for `limited` cloud sandboxes in Claude Managed Agents (beta) moves calls that use another organization's key and calls that fail with any organization's key. Other calls, made with keys from the session's organization (the one running the session) or from trusted organizations, can remain.

Move those out too, as a separate job, and remove their keys. A call whose result the agent needs mid-session can go in a narrow custom tool that your application runs and whose input it checks. A self-hosted worker runs on your own infrastructure. Most other calls run from your machine, CI, or servers.